# True or false: four claims about adopting Claude Fable 5.2

Decide on each statement before reading its answer.

**1. "Claude Fable 5.2 refuses the `computer_20251124` computer use tool wherever it runs."**

False, because of a single exception. Amazon Bedrock doesn't reject the tool. On all other platforms, a Claude Fable 5.2 request declaring it comes back as a 400 error, and `computer_toolset_20260801` is what to declare instead.

**2. "If a conversation moves from Claude Fable 5.2 to another model and no error appears, the reasoning carried over."**

False. Thinking blocks, which hold the model's reasoning, can't be read by most other models when Claude Fable 5.2 produced them. Going back to Claude Fable 5.1 discards those blocks without an error, so a successful response is no evidence that the earlier reasoning survived.

**3. "An effort sweep on Claude Fable 5.2 should begin at `medium`."**

False. An effort sweep means running the same evals at different values of the effort parameter, which governs thinking depth. The default for Claude Fable 5.2 is `high`, and that is where the sweep starts when you rerun evals after leaving Claude Fable 5.1.

**4. "A team on a Claude Opus model has step-by-step instructions for moving to Claude Fable 5.2."**

True. The Claude Fable 5.2 and Claude Mythos 5.2 migration guide handles three origins: Claude Fable 5.1, Claude Mythos 5.1 and Claude Opus models. For most workloads the latest Claude Opus model remains the place to start. Claude Fable 5.2 is the next move when evals on a Claude Opus model at higher effort still fall short of requirements.